A clinical pharmacologist's overview of his trial has swollen to several pages, packed with stepwise dose increases, a mid-study look at the data, and grouping of participants by age. He wants to know where all that detail should live.

Section 4.1, Overall Design, of the NIH/FDA clinical protocol template in the anthropics/healthcare clinical-trial-protocol skill points to later sections for each item. Dose escalation or dose-ranging details should be contained in Section 6.1.2, Dosing and Administration. If an interim analysis is planned, 4.1 notes it and refers to the details in Section 9.4.6, Planned Interim Analysis. If the study includes stratifications, such as sex, race/ethnicity, age or dose, 4.1 identifies them and refers to Section 9.4.7, Sub-Group Analyses.

He moves the dose steps to 6.1.2, notes the interim analysis with a pointer to 9.4.6, and names his age stratification with a pointer to 9.4.7.